Primary Purpose and Outcome Measures in clinicaltrials.gov each have a counterpart in a protocol's summary table. Primary Purpose corresponds to the trial's objectives, and Outcome Measures corresponds to its endpoints. Whatever primary and secondary objectives and endpoints the summary gives should match those stated in the protocol body. This guidance appears in the Synopsis (Section 1.1) of the NIH/FDA protocol template used by the clinical-trial-protocol skill in Anthropic's `anthropics/healthcare` repository.